A QA specialist has just finished writing the code that runs and scores a set of spreadsheet tasks. Before comparing real models, she wants evidence that the scoring itself works.

Anthropic's eval-audit-and-sweep skill, from the "Picking the Right Model" workshop, covers this in its audit checklist. It tells Claude to check whether the harness, the code around the model call, has been tested on a known-good and a known-bad case. The known-good case is a model or oracle that should score near 100%. The known-bad case is a random or null baseline that should score near chance.

Each run has a clear reading. If the oracle doesn't pass, the harness or the grader is broken. If the random baseline doesn't fail, the grader is too lenient.